`prStatusFooterEnabled` is a Boolean global config key in Claude Code, stored in `~/.claude.json` and `true` by default. It shows a badge in the prompt footer for the open pull request or merge request of the current branch. A colored underline on the badge indicates the request's status. In `/config`, the key has the label **Show PR status footer**.